**Q: I'm on Windows using Command Prompt inside VS Code. When I ask Claude in the chat panel about the command I just ran, it can't see it. Why?**

The Claude Code VS Code extension looks up your terminal commands through VS Code's shell integration feature. Shell integration isn't available in Command Prompt, and it's also unavailable in Windows PowerShell under its default execution policy. In either terminal, Claude can't look up the commands you ran.

For a terminal that lacks shell integration, include the output in your prompt with `@terminal`. Missing shell integration is one of several common causes: terminal access is also unavailable on Amazon Bedrock, in other sessions that skip feature flags, and when the `claudeProcessWrapper` extension setting is set.